**Memo to a Teammate Adding a Beta Streaming Call in C#**

You asked what to watch for when your streaming code on the Claude API calls `client.Beta.Messages` while the rest of our code calls `client.Messages`. The answer starts with the aggregator, the helper object that collects a stream's events so that the SDK can hand back the finished message.

Our existing handler looks like this:

```csharp
var aggregator = new MessageContentAggregator();
await foreach (RawMessageStreamEvent streamEvent in client.Messages.CreateStreaming(parameters).CollectAsync(aggregator))
{
    // handle each event here
}
Message message = aggregator.Message();
```

`CollectAsync(aggregator)` is chained directly onto `CreateStreaming(parameters)`. As the loop reads each event, the aggregator collects it too, and once the loop has finished, `aggregator.Message()` gives us the final `Message`.

For `client.Beta.Messages`, the C# SDK has a separate class, `BetaMessageContentAggregator`. Use it there in place of `MessageContentAggregator`, which goes with `client.Messages`.

Please also keep to a single pass. Going over a stream again does not replay what was already received, because every pass sends a new request. A loop that handles events followed by a call to `.Aggregate()` therefore makes two requests. Collecting during the loop is how our handler avoids that: it sees the events and gets the message from the one request it made.